Both Claude Fable 5 and Claude Mythos 5 launched on June 9, 2026 with a 1M token context window by default and a maximum of 128k output tokens. Token counts on these two models came from the tokenizer that Claude Opus 4.7 introduced. Under it, a given text produced roughly 30% more tokens than on models before Claude Opus 4.7. That figure was approximate, since the exact increase depended on the content and on the shape of the workload.